At a design agency, OpenSSH is installed under each Windows user's local application data folder, so the full path differs for every person. Marek, who handles IT, does not want to write one configuration per employee.

Claude Desktop on 3P allows for this layout. When the `sshTransport` key is `system-openssh`, meaning Code connects with the device's OpenSSH program, a Windows `sshClientPath` may start with `%LOCALAPPDATA%\`. The path must still name an `.exe`.

Two limits apply. Device management must set such a path as a plain string, and organizations that use the Admin Console cannot use one. Marek also checks the folder's permissions, because `sshClientPath` should point where users cannot write: anyone who can replace the program can see SSH passwords and get around this key and `sshHostAllowlist`.